**Q: Pend letters in the Prior Authorization Review skill: how do I list what's missing and when it's due?**

Use the two placeholders reserved for pend letter templates. In the Prior Authorization Review skill from Anthropic's anthropics/healthcare repository, `[DOC_REQUESTS]` is replaced with a formatted list of required documentation. `[RESPONSE_DEADLINE]` is replaced with the date by which the information must be submitted, written as MM/DD/YYYY. A pend template could contain:

```
Required documentation:
[DOC_REQUESTS]

Submit by: [RESPONSE_DEADLINE]
```

Both placeholders apply to pend letters only. For the skill to find the template, the file name must contain "pend" or "pending", as in `medicaid_pend_notification.txt`.